**What exactly should I type to get Claude Cowork to build a review skill for managers?**

First put your performance framework, rating definitions, review template and manager cycle instructions in one folder, such as People/perf-cycle, and give Claude access to it in the Claude desktop app. Then use this prompt in Claude Cowork with that folder selected:

```
Help me build a /manager-review skill for our managers. The skill should walk a manager through gathering input, scoring against our competencies, and drafting the review in our template. It should quote our rating definitions verbatim and never invent criteria that aren't in the framework.
```

The prompt asks for a reusable skill, lists the steps in order, and states what the skill must not make up. It works with or without the Human Resources plugin.